**How to set up a Visual Studio project for a Zoom Windows Meeting SDK app and prepare it for release**

These steps follow the Windows Meeting SDK deployment guide in the partner-built Zoom plugin, which is kept in Anthropic's knowledge-work-plugins repository on GitHub. The guide is based on Zoom Windows Meeting SDK v6.7.2.26830.

*Point the project at the SDK folders.* The SDK keeps runtime DLLs in `\bin`, header files in `\h` and link libraries in `\lib`.

1. Under Configuration Properties → General, set Output Directory to `...\bin`.
2. Under Configuration Properties → VC++ Directories, set Include Directories to `...\h`.
3. On the same VC++ Directories page, set Library Directories to `...\lib`.
4. Under Linker → General, set Output File to the location where you want the `.exe`.
5. For Release builds, set C/C++ → Debug Information Format to `None`.

*Work through the deployment checklist.*

1. Copy the SDK DLLs from `\bin` to the app directory.
2. Copy the Microsoft Visual C++ (VC++) runtime DLLs that match the app's architecture.
3. Handle the `bin/aomhost` directory by architecture. For x64 and ARM64, remove it. For x86, copy the runtime DLLs into both `bin` and `bin/aomhost`.
4. Exclude the protected files from code signing. These are eight SDK files that must not be re-signed: `CptControl.exe`, `CptHost.exe`, `CptInstall.exe`, `CptService.exe`, `CptShare.dll`, `zzhost.dll`, `zzplugin.dll` and `aomhost64.exe`.
5. Test on a clean machine that does not have Visual Studio installed.
6. Add the following command to the upgrade process. It runs with administrator privileges before the new version is installed.

```cmd
cptinstall.exe -uninstall
```